**Decision guide: which mcp-builder checklist items depend on the server**

Some items in the Python MCP quality checklist of the mcp-builder skill (in Anthropic's anthropics/skills repository) bind every tool of an MCP (Model Context Protocol) server. Others apply only in certain cases.

**Required throughout**

- Each tool's `@mcp.tool` decorator, which registers the tool with the FastMCP framework, supplies both `name` and `annotations`. The four annotations to set correctly are `readOnlyHint`, `destructiveHint`, `idempotentHint` and `openWorldHint`.
- All network operations use async/await, async functions are written with `async def`, and HTTP clients are used in async style with proper context managers.

**Conditional**

The Advanced Features group is marked "where applicable", so each item starts from a question.

- *Does a tool need logging, progress or elicitation?* Use context injection.
- *Is there a data endpoint suited to a resource?* Register it as one. The guide recommends resources for data access with simple parameters, through URI templates.
- *Does the server hold persistent connections?* Implement lifespan management, which sets up resources that last across requests.
- *Are the returns structured?* Use TypedDict or Pydantic models.
- *Where will the server run?* Configure the appropriate transport. The guide pairs stdio, the default, with local tools and streamable HTTP with remote servers:

```python
mcp.run()
mcp.run(transport="streamable_http", port=8000)
```

Two items from the Code Quality group are also conditional. Pagination is expected where applicable, and filtering options are expected for result sets that could grow large.